Mei builds add-ons for Claude Code at a small design agency and keeps half a dozen of them side by side in one directory. She would like to load the whole set at once, and to drop in a new one or delete an old one without restarting.

Claude Code 2.1.265 added support for pointing the `--plugin-dir` flag at a folder of plugins. Mei gives the flag her parent directory, and each child folder that has a manifest loads as a plugin. The manifest is the condition for loading, so she checks that every add-on's folder contains one. The set also stays current during a session: children added or removed while Claude Code is running are picked up. When Mei copies a seventh plugin into the folder mid-session, it is picked up, and so is the removal of one she deletes.